**Is Claude Opus 4.5 only on Anthropic's own API, or can I get it through a cloud provider?**

Both routes exist. Claude Opus 4.5 is offered on six platforms:

- Claude API
- Amazon Bedrock (bedrock-runtime)
- Claude Platform on AWS
- Claude Models on Google Cloud (Google managed)
- Claude Models on Google Cloud (Anthropic managed)
- Microsoft Foundry

AWS and Google Cloud each appear twice, so check which of the two offerings your account uses, because the model ID differs between them. Keep the model's status in mind as well: Claude Opus 4.5 is deprecated. It still works, it retires on January 22, 2027, and Claude Opus 5.6 is the recommended replacement.